**What is sec-default in Claude Code?**

It is Claude Code's security default for organizations: one of the mods (plugins whose behaviour lives in a hooks module) that ship inside Claude Code, with its source in the `mods` folder of the anthropics/claude-code GitHub repository. It sits outermost in the hook chain and does two jobs. First, it keeps an organization's classic hooks, managed CLAUDE.md and rules, settings, MCP allowlist, deny rules and permission prompts out of reach of the user tier, where the plugins a person installs run. Second, it keeps a person's mod from carrying out the model's call before the permission check has allowed it. Everything else passes through it untouched.